**Reading the $0.81 per session figure**

A session cost $0.81 USD when a Claude Sonnet 5 triage agent ran at default effort from start to finish with nothing altered, in a test that Anthropic ran on August 24, 2026 (5-minute prompt cache, five sessions per arm, list prices applied to the Claude API usage fields). Comparisons with the arms that broke the cache need care, because those started at low effort and only later moved to the default and gained a tool. The $0.81 USD figure belongs to the baseline, called the no-change arm.